When the servers at a greenhouse-monitoring startup came back after a five-hour network-room outage, the developer braced for five backlogged hourly summaries arriving at once. One arrived. The daily plan, due four hours earlier, never did.

Self-hosted Claude Managed Agents doesn't replay everything that a scheduled deployment (an agent run at set times) missed while every server was down. After the outage, only the latest missed run starts, and only if it's less than an hour late. The most recent hourly summary met that condition. The daily plan was four hours late, so it was skipped.

To find what was dropped, search the server's log for:

```
skipped a deployment's scheduled runs
```

If the daily plan is still wanted, the deployment's creator can run it manually; nobody else can.